`$client->beta->sessions->events->streamStream()` takes a Claude Managed Agents session ID and returns an iterable stream of that session's server-sent events (SSE). In the PHP SDK (beta namespace) its `requestOptions` argument supplies a streaming Guzzle client under the `transporter` key. A `foreach` loop reads the events one at a time, and `$stream->close()` is called once the loop has finished.

```php
$streamingClient = new GuzzleHttp\Client(['stream' => true]);
$stream = $client->beta->sessions->events->streamStream(
    $session->id,
    requestOptions: ['transporter' => $streamingClient],
);
foreach ($stream as $event) {
    if ($event->type === 'session.status_idle' && $event->stopReason->type !== 'requires_action') {
        break;
    }
    if ($event->type === 'session.status_terminated') {
        break;
    }
}
$stream->close();
```